**`thinking.display` set to `"summarized"` in the Claude API**

`display` is a field of the Claude API's `thinking` request parameter that controls what text the thinking blocks in a response carry. Setting it to `"summarized"` asks for a summary of Claude's reasoning in those blocks. The field often has to be set explicitly, because many Claude models default to `"omitted"`, under which a thinking block holds a signature and no text. The default depends on the model. This request fragment shows only the relevant field:

```json
{
  "thinking": {
    "display": "summarized"
  }
}
```